Owen, a technical writer, has a small logging script that should record every slash command he types in Claude Code. His first plan was to list each command by hand in the configuration and extend the list whenever he adds one.

He doesn't need the list. The `UserPromptExpansion` hook event runs when a typed command expands into a prompt, and its matcher, the filter that decides whether the hook fires, is compared with `command_name`. A matcher such as `deploy` targets that command, while an empty matcher makes the hook fire on every prompt-type command. Owen leaves it empty in `.claude/settings.json`, pointing at his own script:

```json
{
  "hooks": {
    "UserPromptExpansion": [
      {
        "matcher": "",
        "hooks": [
          { "type": "command", "command": "${CLAUDE_PROJECT_DIR}/.claude/hooks/log-commands.sh", "args": [] }
        ]
      }
    ]
  }
}
```